Scheduled deployments in Claude Managed Agents, the beta feature that lets an agent start sessions on a recurring cron schedule, are limited to a maximum of 1,000. The limit is counted for each organization. An organization that needs more than this number should contact Anthropic support.